`<windows.h>` must be the first header included in code for the Zoom Meeting SDK for Windows, according to the Zoom plugin's Windows Meeting SDK skill. `<cstdint>` must come second, because the SDK headers use `uint32_t`. Other standard headers follow, and `<zoom_sdk.h>` comes after them. The skill warns that a different order leads to build errors.

```cpp
#include <windows.h>      // MUST be first
#include <cstdint>         // MUST be second (SDK headers use uint32_t)
// ... other standard headers ...
#include <zoom_sdk.h>
```